A supervisor wants to know how long one case took, what data fed it, and whether appeal details accompany a denial. The last two sections of the audit justification document from the Prior Authorization Review skill (anthropics/healthcare repository) hold those answers.

The Audit Trail lists all MCP connectors and data sources consulted. It records review timestamps for request received, assessment completed and total review time. It also reports three quality metrics: clinical extraction confidence, overall assessment confidence and average criteria evaluation confidence.

Regulatory Compliance contains a Decision Policy Matrix checklist covering provider verification, code validation and criteria evaluation results. It adds appeals process information where applicable for DENY decisions. In default mode the skill's AI recommends APPROVE or PEND only, with the decision logic configurable in rubric.md.